**Same request, different result on two Claude models**

One request can succeed on an earlier Claude model and fail with a 400 error on a Claude 4.6 model. A likely cause is a half-written assistant message at the end of the conversation, supplied so that Claude would finish it. That technique is called a prefilled response, and support for it on the last assistant turn ended with Claude 4.6 models and Claude Mythos Preview. Assistant messages at other positions are unaffected, so they do not have to be removed.